# Glossary: request settings and terms around adaptive thinking

**Adaptive thinking.** Claude's way of reasoning, in which it determines for each request whether to think and for how long. Select models offer it. In Managed Agents it is always on. In the Messages API it is on by default, with some cases where it starts off.

**`thinking: {"type": "adaptive"}`.** The Messages API setting that enables adaptive thinking where it is off by default. It also works on models that already think by default, so a single request shape serves both kinds.

**`thinking: {"type": "disabled"}`.** The Messages API setting that turns adaptive thinking off. It takes effect only on models that accept the value, so it cannot be assumed to work on every model.

**`budget_tokens`.** A fixed token budget for thinking. Adaptive thinking does not take it. Code that still sets one should be converted by following the extended thinking migration guide.

**`tool_choice`.** The setting that can force Claude to call a tool. When it does, the call is the first thing in the response and no thinking is produced, even though adaptive thinking is active. Some models reject forced tool use altogether.

**Zero data retention.** A data handling status for which adaptive thinking is eligible. Restrictions apply to Covered Models.

**HIPAA readiness.** A second data handling status for which adaptive thinking is eligible. The endpoint that both statuses apply to is `/v1/messages`.